A developer at a support-software company uses the Agent SDK to run hundreds of automated processes across many servers and user accounts. All of them get the same instructions, yet each worker keeps paying to process those instructions afresh.

The cause lies in how prompt caching works in Claude Code. The API reuses cached content only when the prefix, the start of a request, matches exactly. The system prompt comes first in the request and embeds the auto memory paths, so workers whose paths differ have prefixes that diverge early, and everything after the difference is recomputed.

Agent SDK callers running fleets can improve caching across users and machines by moving the auto memory location out of the system prompt. The API's limits still apply: caches are isolated between organizations, on some providers between workspaces, and sharing requires the same model, speed, and prefix.